# Two Turn Loops in Claude Commerce Agents

The GitHub repository anthropics/commerce-agents defines a shopping agent for customers and a merchant agent for back-office staff. It contains two versions of the turn loop, the code that carries a conversation through one exchange, because newer Claude models behave differently from older ones.

According to the repository's deployment guide, models after Claude 5.0 differ in three ways. They sign their thinking over the conversation that came before it. They refuse a forced `tool_choice`. They also return any text written beside a tool call as a hidden thinking block. For these models the config value `append_only_history` is true, and that value picks the loop.

| | 5.5 models | Earlier models |
|---|---|---|
| Per-request context | A system message kept in the stored conversation | A second system block |
| Grounding gates and the merchant's staging reminder | Off | On |
| The reply's text | After the components, in a round of its own | Ahead of the components; the chips end the turn (`close_on_presentation`) |
| Long sessions | `clear_tool_results_above_tokens` | `compact_history_above_tokens` |

Read by column, the table describes two designs. A 5.5 model such as `claude-sonnet-5-5` receives its per-request context inside the stored conversation, runs without the grounding gates or the staging reminder, and writes its reply in a separate round once the components are out. An earlier model gets that context as an additional system block, runs with the gates and the reminder active, and writes its text first, with the chips closing the turn.

Each side also has its own setting for sessions that grow long: `clear_tool_results_above_tokens` for the 5.5 models and `compact_history_above_tokens` for earlier ones. The guide states that a stored conversation continues on either side.